**Design note: adopting Linked billing while it is in beta**

*Proposal.* Let customers pay for the Claude API usage that our product generates through their own Claude organizations. With Linked billing, each customer approves our OAuth app once. The approval connects their organization to one of our user profiles, which are records in our organization that stand for customers.

*Release status.* Claude Platform OAuth is a Beta Service, meaning prerelease software. It's provided under our agreement with Anthropic, such as the Commercial Terms of Service, together with the Service Specific Terms. Endpoints, parameters and behavior can change during the beta, and the service might not be suitable for production use. We should plan time for such changes.

*Beta header.* The header value is `user-profiles-billing-2026-10-01`. We need to attach it only to requests that send `billing_policy`.

*Model coverage.* Every model that we call on a customer's bill has to come from the supported list:

- Fable: `claude-fable-5-2`, `claude-fable-5-1`, `claude-fable-5`
- Mythos: `claude-mythos-5-2`, `claude-mythos-5-1`, `claude-mythos-5`, `claude-mythos-preview`
- Opus: `claude-opus-5-6`, `claude-opus-5-5`, `claude-opus-5`, `claude-opus-4-8`, `claude-opus-4-7`, `claude-opus-4-6`, `claude-opus-4-5-20251101`
- Sonnet: `claude-sonnet-5-6`, `claude-sonnet-5-5`, `claude-sonnet-5`, `claude-sonnet-4-6`
- Haiku: `claude-haiku-5-5`, `claude-haiku-4-5-20251001`

*Prerequisites.* Before any customer can be linked and billed, the app needs three things configured: client authentication, an operator service account that our back end uses to send the requests, and a default workspace.